**Bypassing the Claude apps gateway telemetry relay**

Telemetry from Claude Code sessions signed in with `/login` can go straight to an organization's collector instead of passing through the Claude apps gateway. Given a base URL like `https://otel-collector.example.com:4318`, Claude Code exports over OTLP/HTTP to that URL plus `/v1/metrics`, `/v1/logs`, or `/v1/traces`. Machines running a version older than v2.1.265 still export through the relay. The base URL goes in a gateway managed policy's `env` block as `OTEL_EXPORTER_OTLP_ENDPOINT`.

```yaml
env:
  OTEL_EXPORTER_OTLP_ENDPOINT: https://otel-collector.example.com:4318
```